**`$client->messages->create` in the PHP Bedrock client**

`$client->messages->create` sends a request to Claude on Amazon Bedrock (`bedrock-runtime`) from the Anthropic PHP SDK. It takes the named arguments `maxTokens`, `messages` and `model`, and the prefix on `model` decides the routing: `global.` for the global endpoint, `us.` for the US regional one. The client comes from `Bedrock\Client::fromEnvironment()`. For models numbered 4.6 or lower, pin the SDK to a version that predates the `2026-10-21` API default, which these models do not support on Bedrock.

```php
<?php

use Anthropic\Bedrock;

$client = Bedrock\Client::fromEnvironment();

$message = $client->messages->create(
    maxTokens: 256,
    messages: [['role' => 'user', 'content' => 'Hello, world']],
    model: 'global.anthropic.claude-opus-4-6-v1',
);
```